**Which folder does each definition belong in?**

A new hire at a legal-research company is asked to start a repository describing the firm's Claude Managed Agents resources and needs a layout that tooling will recognize. `ant apply`, in Anthropic's `ant` CLI 2.18.0 or later, syncs one file or skill directory per resource:

```
agents/summarizer.md
environments/cloud.yaml
skills/pr-summary/SKILL.md
memory_stores/notes.yaml
vaults/team.yaml
deployments/nightly.md
claude-lock.json
```

`environments/cloud.yaml` is the environment create body. A skill is a directory with `SKILL.md` at its root. `claude-lock.json` is written by `ant apply`, holds the resource IDs and gets committed.

Name specific files when applying. Passing `.` or a directory walks it to any depth and applies everything that looks like a resource. Conda's `environment.yml`, Kubernetes `deployments/` folders and Claude Code plugins use the same names.